While helping Priya add a checkout page, Claude suggests three side jobs together: a missing index, an outdated comment block, and a duplicated validator. Her habit has been to open three new conversations and paste each description in by hand.

The Code tab of Claude Desktop has a button for this on its current layout, in local, SSH, and cloud sessions. When Claude suggests more than one task at once, **Start all** creates a separate session for each task, and they run in parallel.

For a job small enough to fold into the work in progress, **Do it here** is the alternative. That button sends the suggested work to Claude as a message in the session Priya is already using. She wants the three jobs out of her checkout conversation, so she clicks **Start all**.